# Handover Questions: Taking Over a Claude Domain Verification

These answers are for an administrator who inherits a half-finished domain verification for single sign-on (SSO) on a Claude Team or Enterprise plan, or in a Claude Console organization. Verification works by publishing a DNS TXT record that proves the company owns its domain.

*The previous admin published a record, yet the domain is Pending. What should I ask them?*
Ask whether they removed the domain and added it again afterwards. Each re-add creates a fresh verification value, which leaves the earlier DNS record out of date until it is updated with the new string.

*They say no. What else could be wrong with the value?*
It could be off by as little as one character, which is enough to keep the status at Pending. Letter case counts, and the complete string is required, with its `anthropic-domain-verification-…=` prefix.

*Can I view the expected value to compare?*
The admin console does not redisplay it for a Pending domain. If nobody saved it from the setup screen, remove and re-add the domain, save the new value, and publish that.

*The record is right and has propagated, and nothing changes. What now?*
Contact Support.

*The domain is verified. Is there a new setting to consider?*
Yes. On the Organization and access settings page, a **Restrict organization creation** toggle now appears under **Security**. Enable it if you want to prevent users from using your verified domains to create new Claude or Console organizations, personal accounts included.